Only relevant content should occupy Claude's context window at a given moment, and Agent Skills on Claude Platform are built to ensure that. Take a custom `pdf-processing` Skill and a request to summarize a PDF's text. The Skill's name and description were present from startup, its `SKILL.md` instructions load because the request triggers the Skill, and `FORMS.md` stays unread because no form filling is needed. This pattern of metadata always, instructions when triggered and resources as needed is called progressive disclosure.